**Only have HubSpot hooked up so far. Am I right that business-pulse will still give me something?**

Yes, that's right. The business-pulse skill in Anthropic's small-business plugin builds its one-page snapshot from whatever connectors happen to be connected, and it degrades gracefully when some are missing. One connector gives a partial pulse, and the full stack gives the full picture. With HubSpot alone, the data available is the pipeline: stages, deals that moved or closed, deals gone cold and new leads. The skill tells Claude to include only sections where real data exists and to omit headers for connectors that weren't available. Connecting a ledger such as QuickBooks or Xero later would feed the Cash & Finance section as well.